**Q: I came across a WeWeb plugin while browsing the Claude marketplace. I'm new to all this, so what is it actually for?**

WeWeb is a plugin for building WeWeb projects using Claude, and its listing is at claude.com/marketplace/plugins/weweb. WeWeb itself has a no-code editor, meaning an editor where a project is built without writing code. The listing calls the integration WeWeb MCP and says that it lets you use all the features of that editor through Claude. That coverage claim is the listing's own. The page has an "Add to Claude" link and names the plugin's tools, which include `createPage`, `addElements`, `createDesignSystemTokens`, `createTableView` and `createApiBackendWorkflow`.